**Q: My plugin has no MCP server, only a hook that posts to a URL and a skill with `allowed-tools`. I figured `reach` would say `remote`. Why `privileged`?**

In the Claude Plugins API (Claude Enterprise organizations), `remote` means a version declares an MCP server or a CLI, or something counting as one. A version that is not `remote` is `privileged` if it declares a hook of any type (even one posting to a URL), a monitor, a language server, settings, or a Claude Code workflow; any file in a root `workflows/` folder counts as a workflow.

It is also `privileged` when a skill, command, or other Markdown file pre-approves tools through `allowed-tools` in its frontmatter. The exceptions are an empty value and one naming only `AskUserQuestion`, `TodoWrite`, and `ToolSearch`.